**What values does `config.type` take on a Claude Managed Agents environment, and what changes between them?**

There are two. Claude Managed Agents provisions a container per session as the agent's workspace, where tools such as bash commands, file operations and code execute. The environment's `config.type` decides where that execution happens:

- `"cloud"` runs the container on Anthropic's infrastructure.
- `"self_hosted"` moves tool execution to your own infrastructure.

The agent loop runs on Anthropic's orchestration layer, and `"self_hosted"` relocates the tool execution. Choose it when the agent's commands and file operations should run on machines that you operate, and choose `"cloud"` when you want Anthropic to run the container.